`--post`, a flag of the `claude ultrareview` subcommand in Claude Code, posts the finished findings of an ultrareview (research preview) to the pull request as one plain comment from your GitHub account. It works on `github.com` pull request targets; given any other target, Claude Code ignores the flag and says so. Its counterpart `--no-post` is the default and takes precedence when both are passed. Both flags need Claude Code v2.1.227 or later.

```bash
claude ultrareview 1234 --post
```